"Unreal Versioning and Compatibility", a reference in the partner-built Zoom plugin for Claude, has a list headed "Contradiction/Drift Notes". One entry there concerns the `CHANGELOG.md` file in the Zoom Meeting SDK package for Unreal Engine. At the time the reference was written, that file pointed to a Windows changelog URL, and the reference labeled this a "packaging inconsistency". The plugin sits in the GitHub repository anthropics/knowledge-work-plugins.